Dev, a new hire on a web team, opens his first pull request and sees a check titled **Waiting on human review from any person (1/2)**, plus a comment from Claude. He wonders whether he can only watch this status or whether he can interact with it from the pull request.

The check comes from Claude Approvals, which follows the repository's policy in `.claude/approvals.yml` and reports who still has to approve. The check's title says what is still needed, and Claude's comment gives the reasons. Beyond the check, Approvals supports comment commands for working with it on a pull request. The Claude Code guide to working with Claude Approvals on a pull request covers those commands along with the check titles.

Approvals is in public beta for Team and Enterprise plans, as part of Claude Ship, and works on github.com, including GitHub Enterprise Cloud.